To keep one Claude API client out of OpenTelemetry tracing, a Go developer states that while building the client with the Anthropic Go SDK. A program can hold such a client next to another that was given a tracer provider, the object that creates spans. The opt-out is the client option `option.WithoutOpenTelemetry()`:

```go
client := anthropic.NewClient(option.WithTracerProvider(provider))
quietClient := anthropic.NewClient(option.WithoutOpenTelemetry())
```